**Q: I'm on Claude Max with a URL for an MCP server. Walk me through adding it?**

On Free, Pro, Max, and Ultra plans, you add a remote Model Context Protocol (MCP) server to your own account as a custom connector; Free allows one. These connectors reach unverified services, so review the security and privacy guidance first.

1. Open the Connectors directory (claude.ai/customize/connectors).
2. Select **Add**, then **Add custom connector**.
3. Enter the URL, plus a name if asked, and click **Continue**.
4. Check the name and sign-in settings, keeping **Detected** options unless the server's documentation says otherwise. Enter any credentials.
5. Click **Add**.
6. Click **Connect** if shown, and sign in if the server asks.